An `anthropic_service_account` block in the Anthropic Terraform provider (public beta) can be as short as one argument. The provider's documentation gives this example, in which `ci-deploy-bot` is a sample name:

```terraform
resource "anthropic_service_account" "example_service_account" {
  name = "ci-deploy-bot"
}
```

The block declares a service account, a named non-human identity within the caller's Anthropic organization, and sets nothing except `name`.